**Letting an agent edit files without approval prompts (Claude Agent SDK)**

A script that asks an agent to add doc comments or refactor a module may want the edits applied with no prompt along the way. The Claude Agent SDK provides this through the permission mode `acceptEdits`. Python code writes it as follows, here combined with file checkpointing so tracked edits can be rewound:

```python
ClaudeAgentOptions(
    enable_file_checkpointing=True,
    permission_mode="acceptEdits",
    extra_args={"replay-user-messages": None},
)
```

TypeScript code places the camel-case form in the options given to `query()`:

```typescript
permissionMode: "acceptEdits" as const
```